Amara looks after her team's recurring Claude Code jobs that run in the cloud. She wants to choose how hard the model works on the nightly dependency report, and she is tired of pasting the environment's shell setup into a desktop editor just to read it with line numbers.

Claude Code 2.1.312 (October 27, 2026) added something for each need in cloud sessions. The model picker gained an effort level, shown when creating or editing a routine that runs in the cloud. She edits the nightly routine and picks the effort level alongside the model. The setup script box in cloud environment settings gained a Bash editor with colors, line numbers and a Copy button. She can review and change the script in that box, and press Copy when a teammate asks for it.